"Where are last spring's changes?" asks a developer at a podcast network. Her history page for Claude's Slack configuration begins abruptly in June, and a script that resubmits identical settings each morning never appears in it.

Both gaps are expected. The Activity Feed records Claude Tag changes only while the Compliance API is on for the organization. It records nothing in four cases:

- Changes made before the Compliance API was first turned on, or while it is off
- `GET` requests
- Requests that change nothing, unless they send a secret
- Requests refused before anything is stored

If the network first turned on the Compliance API in June, the spring changes were never recorded. The morning script leaves no events because its requests change nothing and send no secret. The Claude Tag API that the script calls is a beta for Claude Enterprise organizations only.